A deal team lead wants to see which repeatable processes her firm has set up, check earlier runs of one, and then start it again from a chat with Claude. Metal's listing in the Claude marketplace provides five workflow tools that line up with those steps. `list_workflows` and `get_workflow` concern the workflows themselves. `list_workflow_runs` and `get_workflow_run` concern runs of a workflow. `run_workflow` is the tool whose name corresponds to starting one. A condition comes with that last step: Metal's description says it runs approved workflows, and that it does so while respecting each user's Metal permissions. The team lead should therefore plan around workflows that have been approved and around what her own Metal permissions allow.